**Automatic and on-demand checks in the SonarQube plugin**

SonarSource's SonarQube plugin for Claude works in two ways: some checks fire by themselves, and others run when the user asks.

| | Trigger | What happens |
|---|---|---|
| Secrets scanning | Claude reads a file, or the user enters a prompt | The content is scanned for 450+ secrets patterns |
| Agentic Analysis (when enabled) | A file is edited | PostToolUse hooks run SonarQube analysis |
| Slash commands and natural prompts | The user makes a request | The requested information or analysis is returned |

The two automatic checks sit on opposite sides of the model. According to SonarSource, secrets scanning covers every file Claude reads and every prompt entered, and it takes place before the content reaches the LLM context window, so that secrets do not leak to the model. Agentic Analysis acts on what has just been written. A PostToolUse hook runs after a tool has been used, and here the hooks analyze the code after every file edit without manual invocation. Issues are caught as they are introduced, not after a CI pipeline or pull request. This feature requires SonarQube Cloud with those features enabled in the organization's admin settings.

On the on-demand side, slash commands report quality gate status, open issues, coverage, duplication metrics and dependency risks without the user leaving the terminal. After setup, `/sonarqube:quality-gate` checks quality gates, and prompts such as "analyze my code for issues," "show open SonarQube findings," or "check my coverage" are the conversational alternative.